**Q: Where on a Claude Message Batch result entry is the input I sent? I need it to retry refusals and can't find the field.**

You can't find it because it isn't there: results from Message Batches don't include the original request. What links a result to its input is the `custom_id` you assigned on submission, so your retry code needs its own record of the requests, keyed by that ID. A Python dictionary is enough:

```python
prompts = {
    "question-1": "How do I prevent buffer overflows in C?",
    "question-2": "What does a firewall do?",
}

for entry in client.messages.batches.results(batch_id):
    result = entry.result
    if result.type == "succeeded" and result.message.stop_reason == "refusal":
        original_prompt = prompts[entry.custom_id]
```

With `original_prompt` recovered, you can rebuild the refused request for another model.